A software architect is debating whether to hand a long analysis to one powerful model in a single pass or to break it into stages. Hebbia, which builds AI diligence software for finance, chose stages. As of July 2026, it was adopting the Claude Agent SDK to compose its jobs as smaller, repeatable, checked steps rather than a single model run. Hebbia's reasoning was that decomposing the work still matters "no matter how brilliant the model is," because firms want control over which documents feed the analysis and how each step is built. Hebbia took this position at a time when Claude Fable 5 had posted the biggest accuracy gain its research team had recorded.